# Troubleshooting the local Microsoft 365 connector in Claude Desktop on 3P

These entries cover the Microsoft 365 server that Claude Desktop runs on the user's device, along with the Microsoft Entra app registered for it.

**`AADSTS7000218` during brokered silent token acquisition.** The Entra app has **Allow public client flows** set to No. Open **Authentication**, find the control on the **Settings** tab under **Web and SPA settings** (under **Advanced settings** in older portal versions), switch it to **Yes**, and save. The tenant also needs a Conditional Access policy that blocks the device-code authentication flow to prevent device-code phishing. Its scope is All resources, not this one registration.

**The `msauth` URI appears under iOS / macOS.** Nothing is wrong. Brokered sign-in on managed devices needs the broker redirect URI for each operating system you deploy to, entered in the **Mobile and desktop applications** section, and Entra may display the `msauth` URI in a separate **iOS / macOS** section afterward.

**Some tools seem to lack permission.** Select **Test permissions** in the in-app configuration window and sign in to Microsoft. The result names every unapproved permission and the tools that can't work without it. The option requires Claude Desktop 20.3155.0 or later. On a device whose entry comes from the Enterprise Admin Console or device management, it requires 20.10192.0 or later. After you open Microsoft's approval page through the link in the result and come back, the window rechecks the permissions without another click.

**PDF versions of Word or PowerPoint files don't load.** Check that outbound HTTPS to `*.svc.ms` is allowed. The connector gets these PDFs by following a Microsoft Graph redirect to a host of Microsoft's choosing, located under `*.svc.ms` on a commercial tenant. Allow it on every cloud, since Microsoft lists it with the SharePoint and OneDrive endpoints for commercial and GCC, GCC High, and DoD tenants.